A restaurant trainee memorizing fifteen daily specials keeps recalling the first few and the last few while blanking on those in between. That evening he gives Claude a long list of study requests and wonders whether an AI model has the same weak spot.

Psychologists have studied his pattern for over a century and call it the serial position effect. Items at the start of a list benefit from primacy, meaning they get rehearsed more. Items at the end benefit from recency, meaning they are still fresh. The middle gets neither advantage, so recall plotted by position forms a U-shaped curve. Large language models exhibit the same pattern across the text they are given. When he writes a long prompt for Claude, the requests that matter most belong at the beginning and the end rather than halfway down.